There are three ways to ask Claude Code for a vulnerability scan once the Claude Security plugin is installed. You can write the request as an ordinary sentence, such as "scan the whole repo with the Claude Security plugin". You can name the job in arguments, as in `/claude-security scan my branch`. Or you can browse the available jobs, among them **Scan codebase**, a scan of a set of changes, and **Suggest patches**, in the menu that a bare `/claude-security` opens.